Role requirements for Linked billing testing (Claude Platform OAuth, beta) differ by side. The developer, who tests and publishes the app, needs the Admin role in their own organization along with an app that is set up for Linked billing. The test user, who links an organization to the pre-launch app, needs either the Admin role or the Billing role in the organization being linked.